**A conversation about skill permissions**

*Two engineers are drafting an AWS IAM policy for a colleague who maintains skills on Claude Platform on AWS. The actions belong to the `aws-external-anthropic` namespace.*

**Priya:** He publishes new versions of existing skills, so I granted `CreateSkill`.

**Tomás:** That action maps to `POST /v1/skills`, which makes a new skill. A new version goes to `POST /v1/skills/{id}/versions`, and that route needs `UpdateSkill`.

**Priya:** Then I'll swap it. I'm withholding `DeleteSkill` so that he can't remove anything.

**Tomás:** Withholding it blocks `DELETE /v1/skills/{id}`, so the whole skill is safe. Single versions aren't. `DELETE /v1/skills/{id}/versions/{version}` falls under `UpdateSkill`, which means the action that adds versions also removes them.

**Priya:** He has to see the version history first. Is that `ListSkills`?

**Tomás:** No, `ListSkills` maps only to `GET /v1/skills`. The history at `GET /v1/skills/{id}/versions` is authorized by `GetSkill`. Claude Managed Agents works the same way: `GET /v1/agents/{id}/versions` needs `GetAgent`, and `ListAgents` covers just `GET /v1/agents`.

**Priya:** Does `GetSkill` stop at metadata?

**Tomás:** It also opens `GET /v1/skills/{id}/versions/{version}/content`, so he can download a version's content. Two other actions reach content as well. `GetFile` includes `GET /v1/files/{id}/content`, and `GetBatchInference` includes `GET /v1/messages/batches/{id}/results`. If we wrote `Get*`, he could pull file bytes and batch results even though the grant looks read-only.

**Priya:** We'll name the actions individually, then:

```text
aws-external-anthropic:ListSkills
aws-external-anthropic:GetSkill
aws-external-anthropic:UpdateSkill
```